`programs.efs.status` in a Claude API user profile is Anthropic's decision on the represented entity for Enterprise Frontier Safeguards. It is `pending` while the decision is awaited, `active` once Anthropic has approved the entity for the program, and `rejected` once Anthropic has declined or removed the entity. An `active` status does not mean that any one feature is approved, so read the needed feature in `programs.efs.features`. Lists show `efs` as `null`, and `programs` is absent under `user-profiles-2026-09-04` and earlier beta headers.